`web_fetch.url_sources.client_tool_results.except.tools` is a read-only list in the `anthropic_beta_bedrock_agent` data source of the Anthropic Terraform provider, which reads a Managed Agents agent on Amazon Bedrock. It names the custom tools whose results do not contribute URLs that web_fetch may fetch. The list holds between 1 and 128 entries, each with a different name. An empty list is rejected; to leave out no tool's results, use "all".